An Okta custom authorization server is mandatory for Workload Identity Federation with the Claude API, and the server named `default` counts as one. The Okta org authorization server does not work for this purpose. Okta publishes no signing keys for the tokens that the org server issues directly, so external parties cannot validate them. The org server is recognizable by its token endpoint, `/oauth2/v1/token`, which has no authorization server ID in the path.